An instrumentation engineer has modelled a row of similar pumps and now needs each pump's properties linked to the right recorded signals, without working through them one by one. The bind-historian-tags component of the Timebase Atlas plugin, listed on the Claude marketplace, covers this job. It binds Timebase Atlas properties to Timebase Historian tags. By the listing's description, the component finds the tags and matches them to instances (the individual items in the model, such as each pump) and to their properties. It also works out the binding paths for a whole series, which suits his row of pumps, and it checks the property ranges and pins.